An engineering manager planning a port to a stricter language asks who should decide, at each spot in the code, which object owns a piece of memory or whether a value can be empty. She doubts that each translating agent should judge for itself.

Section 5 of the rulebook template in Anthropic's Claude Code Migration Kit (`templates/RULEBOOK.md`), titled "The gap inventory," agrees with her. It has a placeholder where she names her migration's gap, with lifetimes, ownership and nullability given as examples. Decisions about that gap are "not made by implementers." They are looked up in `migration/inventory.tsv`, a file with one row per site.

This fits the rulebook's meta-rule that a question two agents could answer differently gets a written answer. An implementer reaching such a site finds its row and applies the recorded decision.